Code w/ Claude 2026 Tokyo ran its sessions primarily in English. Some were presented in Japanese, and the agenda marked those individually; one example was "How to integrate Claude into your daily life" by Yuta Hayashi of Determinant, Inc. on the Builder stage. Live simultaneous interpretation was available in both directions throughout the event. Office hours were held in English.